File uploads and similar other requests made from the Anthropic SDK do not appear in OpenTelemetry traces produced by the Claude API alone. Neither do tools in a self-hosted sandbox or client tools that the tool runner executes. API tracing misses all of these, so a developer who needs them sets up SDK tracing, either by itself or next to API tracing.